Developers on Microsoft Foundry, Claude Models on Google Cloud (Anthropic managed), Claude Platform on AWS or the Claude API have a documented way to place a tool definition within a message. Under preserved thinking, where edits ahead of a thinking block fail the prefix check, this serves as an append-only form. The capability is in beta, and its name is `inline-tools-2026-09-15`.